**Search tools in the Slack connector for Claude**

The Slack connector, an integration in the Claude marketplace that connects Claude to Slack, has four search tools among its 11 listed tools:

- `slack_search_public`
- `slack_search_public_and_private`
- `slack_search_users`
- `slack_search_channels`

All four share the prefix `slack_search_`. Two of the names end in a scope, either public alone or public and private together, and the other two end in the kind of thing searched for, users or channels.